**How an MCP tool asks the user a question mid-call**

Suppose a tool on an MCP server needs a GitHub username before it can finish. Under the 2026-07-28 specification, the server ends the first `tools/call` (id 1) with an `InputRequiredResult` that carries an `ElicitRequest` and a `requestState` string. After asking the user, the client issues a second `tools/call` (id 2) that includes the answer in `inputResponses` along with the `requestState`. From that retry the server rebuilds its state and sends back the final `CallToolResult`. This exchange is the basic workflow of Multi Round-Trip Requests (MRTR), and it also applies to `prompts/get` and `resources/read`.